Shanelle Vasquez runs customer retention and has just finished setting up august, a Claude connector that builds digital twins of users from a company's own data. Facing an empty chat, she is unsure what to ask an individual twin.

The august listing suggests starter prompts, and three of them address a single twin. To look into churn risk, she can try "Ask a power user what almost made them cancel last month". To hear about a colleague's workload, the listing offers "Ask my support lead's twin what is eating their week". For first impressions, there is "How would a skeptical new signup describe what we do after five minutes?". Each one picks out a kind of person and poses one specific question, which matches the connector's one-on-one interview format. Shanelle types any of them directly in Claude.